**Why Claude Code stopped announcing the sandbox at startup**

Someone launching Claude Code 2.1.157, released May 29, 2026, no longer saw the line "bash commands will be sandboxed", because that version dropped the startup banner. Sandbox status was still reported in two other ways. It showed at the moment a command was blocked, and it could be checked on demand by running the slash command `/status`.